**We're granting Anthropic access to our bucket for Enterprise Frontier Safeguards. Doesn't that mean it can read our Transcripts and edit whatever we reply to a Safety Case?**

Neither is true. In the Enterprise Frontier Safeguards beta, Anthropic's identities can't read your Transcripts, the readable copies of your prompts and responses. They also can't write or change your Safety Case Responses.

What Anthropic can do in your customer-owned bucket is read Safety Cases and read your Safety Case Responses. On Amazon S3, that read access goes through the review role. The same permissions and limits hold for a Google Cloud Storage bucket.